**Background auto-update for Claude Code plugin marketplaces**

Background auto-update is Claude Code's unattended refresh of plugin marketplaces and installed plugins, and it runs after a session starts. For a marketplace that you host yourself, it is off by default. The catalog file, `marketplace.json`, has no field that switches it on, so a marketplace owner cannot enable it by editing the catalog. Either an individual user turns it on through `/plugin`, or an admin turns it on in managed settings.